Accuracy barely moved when sampling randomness changed: 95.59% at temperature 0.0, 0.2 and 0.8, with a dip to 94.12% at 0.4 and 0.6. Those scores were recorded on `claude-haiku-4-5`, an older model, classifying 68 insurance support tickets, and they suggest that reasoning before answering keeps outputs stable. The prompt behind them was RAG with chain-of-thought (retrieved examples plus step-by-step analysis), measured with the open-source Promptfoo toolkit for the Claude Cookbook's "Classification with Claude" guide. The temperature axis cannot be repeated on current Claude models, which no longer accept that parameter.